**"I'm done, continue" and re-authentication for MCP servers**

"I'm done, continue" is the confirmation that Claude Code 2.1.288 (October 2, 2026) began waiting for on URL prompts from MCP (Model Context Protocol) servers that can't report when the user is finished. The tool call held until then, so the user could finish in the browser first. That release also added a re-authenticate prompt for an MCP server that asks for more OAuth scope during a tool call.